On Monday morning nobody at a design agency can start an SSH session in Claude Desktop. On Friday, the part-time administrator had edited the managed settings, hoping to switch the host restriction on:

```json
{
  "sshHostAllowlist": true
}
```

The `sshHostAllowlist` setting expects an array of hostname patterns. On Claude Desktop v2.26454.0 or later, a value that Desktop can't read as a list of hosts, such as `true` or an object, counts as an empty array until someone corrects it. An empty array turns SSH sessions off, which explains the outage.

The repair is to supply a real list:

```json
{
  "sshHostAllowlist": ["bastion.example.com"]
}
```

One non-list value is handled differently. `null` counts as unset, and the unset default allows any host, except with a third-party provider, where SSH sessions are off by default.